**Briefing: The Lumin Listing in the Claude Marketplace**

**What it is.** Among the plugins in the Claude marketplace is Lumin, an extension whose tagline reads "Smarter Workflows for Files and Signatures."

**Who it is for.** The listing names developers as its audience. It states that the extension "empowers developers to build smarter, more automated document workflows."

**Where it fits.** Lumin's listing says that the tools are designed for seamless integration, and that they "reduce friction and simplify how files, signatures, and collaboration flow through any Model Context Protocol–powered system." The stated scope is therefore any system that runs on the Model Context Protocol.

**What it contains.** The extension offers seven tools, which are the named operations that it makes available. In the order that the listing gives them, they are:

- `get_lumin_user_information`
- `get_signature_request_on_lumin_by_id`
- `cancel_signature_request_on_lumin_by_id`
- `send_signature_request_on_lumin`
- `get_workspace_list_of_user_on_lumin`
- `upload_file_to_lumin`
- `lumin_markdown2pdf`

**How it handles documents.** The final two entries in that list work on files. Documents reach Lumin through `upload_file_to_lumin`. Markdown becomes PDF through `lumin_markdown2pdf`, and the listing says that the extension can "convert Markdown into high-quality PDFs in seconds."

**Whose claims these are.** The statements about smarter workflows, reduced friction, PDF quality and conversion speed all come from Lumin's own marketplace listing.